# Code review: four proposed edits to a read-only review agent

A teammate has adapted the Claude Cookbook's scheduled repository reviewer, which uses the Claude Agent SDK for Python, and proposed these simplifications.

**Edit 1: removing an "extra" slash**

```python
allowed_tools=[f"Read({repo}/**)", "Glob", "Grep"],
```

Rejected. `repo` is absolute, so this renders one leading slash, which anchors the rule at the settings source. Such a rule matches nothing, and `permission_mode="dontAsk"` then denies every read. Restore `f"Read(/{repo}/**)"`, which renders `//` and anchors at the filesystem root.

**Edit 2: narrowing the hook matcher**

```python
HookMatcher(matcher="Read", hooks=[deny_reads_outside_repo(repo)])
```

Rejected. `deny_reads_outside_repo` builds the `PreToolUse` callback that denies paths outside the repository. Glob and Grep are bare grants in `allowed_tools`, and this hook is what confines them. Keep all three names, separated by pipes:

```python
hooks={
    "PreToolUse": [
        HookMatcher(matcher="Read|Grep|Glob", hooks=[deny_reads_outside_repo(repo)])
    ]
},
```

**Edit 3: indexing the payload directly**

```python
verdict = payload["verdict"]
```

Rejected. The reply is schema-validated, yet the reviewer deliberately checks `verdict` and `findings` again at the point of use, since the code acts on them. Call the helper `verdict_of(payload)`, which turns a missing or unknown verdict into `concerns` so that someone looks. Use `finding_ids(payload)` too, which yields no ids when `findings` is not a list.

**Edit 4: swallowing the error**

```python
except ResultError:
    print("REVIEW-CYCLE-INCOMPLETE")
```

Rejected. The handler around the `run_review` call prints its single `REVIEW-CYCLE-INCOMPLETE` line and must then re-raise. Without `raise`, a failed review would carry on toward a success line.